A retail analytics agent asks a warehouse-reporting tool for year-end sales figures. The tool lives on an MCP server, and its largest report takes around six minutes. On the company's self-hosted Claude Managed Agents server, that call is abandoned at the four-minute mark every time, while small reports succeed.

The relevant setting is `limits.mcp_call_timeout`, with the environment variable `CMA_LIMITS__MCP_CALL_TIMEOUT`. It is how long one MCP tool call can run before the server gives it up, and it defaults to `4m`.

To let the report finish, the developer sets a longer duration, such as `8m`, in the server's YAML settings file and restarts the server. With Docker Compose the file is `compose.config.yaml`, and on Kubernetes it is the `server.config` value of the server Helm chart. The model call timeouts are separate settings, so this key is the one for slow MCP tools.